The `morning-plant-pulse` skill (Claude for Manufacturing plugin) routes mismatched keys from the joined plant exports by class number before any row is numbered. Class 1 (orphan), class 2 (format drift), class 3 (leading zeros), class 4 (revision suffix), class 5 (case and whitespace) and class 8 (duplicate key) go to the numbered Data problems table and its count. Class 7 (date window) goes to the coverage line in the freshness banner and is not a numbered row.